A podcast network's developer sent an update naming one new host for an analytics token, expecting it to join the existing three. Afterward only the new host remained.

Updates to a Bundle credential in the Claude Tag API (beta, Claude Enterprise only) leave omitted fields untouched, but each field that is sent behaves in its own way:

- `display_name` overwrites the name.
- `allowed_hosts` and `path_prefixes` overwrite the entire list.
- `auth`, the secret and its settings, is replaced as a whole object for `bearer` and `basic` credentials.
- For `gcp_service_account_key` and `oauth2_jwt_bearer`, only the fields included in `auth` change, and `null` resets an optional one.

The repair is another `POST /v1/organizations/claude_tag/bundles/{bundle_id}/credentials/{credential_id}` listing all four hosts. It must include the secret too, since the credential will match more requests.